**Why bundle the cash check and the payroll run together? Seems like two different jobs to me.**

Anthropic's plan-payroll skill, in the Small Business plugin, is built on the view that owners don't ask these as two separate questions. Its instructions call "can I make payroll" and "run payroll" one worry, so a single chain handles both: it forecasts cash, chases overdue invoices if there's a shortfall, and then prepares the run. The stated reasoning is practical. Splitting the two across separate sessions, the skill says, "is how a run gets keyed in at 11pm without anyone checking the bank balance first."